### No `params` read on the Python tool runner

`params` is not readable on the beta tool runner in the Claude API's Python SDK: the runner exposes no such read. An application cannot use it to retrieve the conversation after a streaming `ValueError`, the error raised for tool input that cannot be parsed. To restart, the application keeps its own mirror of the history, appending each turn while it iterates the runner, and passes that mirror to a new `client.beta.messages.tool_runner(..., stream=True)` call.